`Plugin "<name>" not found in marketplace` is the failure that existing installs hit in Claude Code after an author renames a published plugin, since each install is recorded under the old name. Authors should avoid renaming altogether. When there is no way around it, existing installs can be migrated to the new name through the marketplace file, the JSON catalog listing the plugin, by adding an entry to its `renames` map.